# How to clear removed features when upgrading the TypeScript SDK to 1.0.0

Version 1.0.0 of `@anthropic-ai/sdk` is the first TypeScript release to use Claude API version `2026-10-21`. Three removals can be handled with a search through the codebase.

**1. Find `compactionControl`.** This tool runner option turned on client-side compaction, meaning conversation summaries requested by the client, and looked like `compactionControl: { enabled: true, contextTokenThreshold: 100_000 }`. TypeScript reports it as an unknown property because the runner's parameters type lacks it. Code that ran on v0.129.0 already got an `AnthropicError` for passing it. Delete the option, and delete imports from `@anthropic-ai/sdk/lib/tools/CompactionControl`, because that module is gone too. For automatic compaction at the same threshold, give `client.beta.messages.toolRunner()` the `compact-2026-01-12` beta and a `compact_20260112` edit in `context_management`, with `trigger: { type: "input_tokens", value: 100_000 }`.

**2. Find `betas` on `client.models`.** The `betas` property, which sends beta headers, has been taken out of `Anthropic.ModelRetrieveParams` and `Anthropic.ModelListParams`. Insert `beta` into the call path and keep the argument as it was:

```typescript
// Before
const page = await client.models.list({ betas: [beta] });

// After
const page = await client.beta.models.list({ betas: [beta] });
```

Calls to `client.models` that never passed `betas` are not affected by this removal.

**3. Find Text Completions calls.** The TypeScript SDK no longer includes this legacy API, and the same holds for the Go, Java, and Ruby SDKs and the `ant` CLI. Rewrite those calls against the Messages API. Newer models and features do not support Text Completions.